Control characters in a browser's failure message, or an extremely long address left by redirects, break the format rules for download reports in the Claude API's browser use tool (`browser_toolset_20260801`). Unicode line separators and paragraph separators are ruled out too, and each value has a maximum length of 4,096 characters. Check these conditions before placing an entry in the `state_changes` array of a `browser_state` block. They apply to four fields: `url`, `path`, `error` and `download_id`. The last of these, which the application assigns itself, also cannot be empty.